A developer at a sports-statistics company borrowed a friend's Python script for attaching a company-held encryption key to a Claude workspace. His own team runs on Claude Platform on AWS, and he wants to know whether the script carries over unchanged.

It needs changes. The script sets up customer-managed encryption keys (CMEK) through the Admin API, whose standard sequence registers an external key, validates it, then attaches it to a workspace:

```python
key = client.beta.organization.external_keys.create(
    display_name="prod-key", geo="us",
    provider_config={"type": "aws", "kms_arn": "arn:aws:kms:..."},
)
client.beta.organization.external_keys.validate(key.id)
client.beta.organization.workspaces.update("wrkspc_...", external_key_id=key.id)
```

Two things differ on Claude Platform on AWS. The client is a different one from the default SDK client used above, and there is no validate step, so the `external_keys.validate(key.id)` line comes out. The methods shown here belong to SDK releases from August 26, 2026 on.